Lucia is a backend developer writing a small script to renew her team's Zoom credentials when they run out, which happens after about 1 hour. She needs the exact request to send.

The MCP setup guide in the partner-built Zoom plugin for Claude shows the Zoom OAuth token refresh as a POST to `https://zoom.us/oauth/token`:

```bash
curl -X POST https://zoom.us/oauth/token \
  -u "CLIENT_ID:CLIENT_SECRET" \
  -d "grant_type=refresh_token&refresh_token=YOUR_REFRESH_TOKEN"
```

The `-u` flag sends the app's client ID and client secret as basic auth; both values were noted when the General app was created. The body sets `grant_type=refresh_token` and carries the current refresh token. The exchange yields a new `access_token` and a replacement `refresh_token`, so Lucia's script has to save both and stop using the refresh token that it just sent.